`strace`, which traces system calls, is the tool that the Anthropic Sandbox Runtime (srt) README recommends for identifying blocked operations on Linux. It is needed because bubblewrap, the Linux sandboxing primitive under srt, provides no built-in violation reporting. Each command below filters the trace for `EPERM`; the first covers all denials, the second file operations and the third network operations.

```bash
strace -f srt <your-command> 2>&1 | grep EPERM

strace -f -e trace=open,openat,stat,access srt <your-command> 2>&1 | grep EPERM

strace -f -e trace=network srt <your-command> 2>&1 | grep EPERM
```